Whether downstream skills can run is the measure of success for one skill in the Claude for Manufacturing plugin, because on its own it shifts no plant number and serves only to enable others. Its joined dataset, not the raw sources, is what `quote-build`, `daily-production-report` and all the reporting skills work from. A bad join consequently spreads into their results as errors that are difficult to debug. That foundation skill is `data-consolidate`.